A TypeScript Agent SDK run can end with a `success` result message whose `is_error` is nonetheless `true`. When that happens, look through the message's `permission_denials` array: the combination can occur when one of the denials has the `auto_mode_unchecked` field (Agent SDK v0.3.337 or later), meaning auto mode refused a tool call with no verdict from its safety check. An application that wants `is_error` to stay false for such runs sets the environment variable `CLAUDE_CODE_DISABLE_UNCHECKED_ACTIONS_ERROR` to `1`.

```typescript
// result is the run's result message
const unchecked = result.permission_denials.filter((d) => d.auto_mode_unchecked);
```